Halfway through a town hall, a participant's permission to question the meeting AI can change, yet the Send button in Ingrid's Windows client stays as it was at the start. She needs a signal to keep it current.

Two callbacks in the Zoom Meeting SDK for Windows cover the privilege to send questions with AI Query, the AI Companion question-and-answer feature. `onSendQueryPrivilegeChanged(bool canSendQuery)` reports a change: true means the user can now send questions, and false means the ability was lost. `onFailedToRequestSendQuery(bool bTimeout)` fires when getting the send-query privilege failed. Both appear in the partner-built Zoom plugin's AI Companion example.

```cpp
void onSendQueryPrivilegeChanged(bool canSendQuery) override {
    if (canSendQuery) {
        // Can now send questions
    } else {
        // Lost ability to send questions
    }
}

void onFailedToRequestSendQuery(bool bTimeout) override {
    // Failed to get send query privilege
}
```